A `404` comes back when the maker of a real-estate listing writer tries a call from the space reserved for qualifying brokerages. A teammate suggests flipping on the retention switch there to see whether the failure goes away.

That switch should stay off. The call is the test that shows whether zero data retention (ZDR) access is on: one request through the workspace for eligible end customers, sent to a model that the company's terms cover. Until access is on, it returns a `404` or the `400` error tied to model-specific data retention requirements. Turning on 30-day retention in that workspace is not the way to clear either error, since this workspace is the one that must not have it.

If the error continues, the company contacts its Anthropic account team. This test applies on the Claude API, Claude Platform on AWS, and Claude Models on Google Cloud (Anthropic managed).